**When the compiler rejects a field that isn't public yet**

A developer on a recipe-planning app must include an undocumented field in a request to Claude. The build fails at once, because the Anthropic TypeScript SDK's definitions describe only the documented API. He considers copying the type definitions and editing them by hand.

A one-line comment solves it. Placing `// @ts-expect-error` directly above the parameter tells TypeScript that an error is anticipated there. The SDK performs no runtime check of the request against its type, so the compiler is the only thing objecting.

```typescript
const message = await client.messages.create({
  max_tokens: 1024,
  messages: [{ role: "user", content: "Suggest a lentil dinner" }],
  model: "claude-opus-5-6",
  // @ts-expect-error baz is not yet public
  baz: "undocumented option"
});
```

`baz` stands in for the real name. The technique has limits: on `DELETE` requests, and on calls lacking query or body parameters of their own, the SDK silently drops extra parameters.